The `SDK` directory in the project layout of the Zoom plugin's Windows Meeting SDK skill (Anthropic's knowledge-work-plugins repository) sits inside the app folder, beside the app's `.cpp` file, `.vcxproj` file and `config.json`. It has an `x64` and an `x86` subfolder. Each of these holds `bin` for DLL files and dependencies, `h` for header files, and `lib` for `sdk.lib`. Two copy commands, one per architecture, fill it from the SDK package:

```cmd
xcopy /E /I sdk-package\x64 your-project\YourApp\SDK\x64\
xcopy /E /I sdk-package\x86 your-project\YourApp\SDK\x86\
```